# What a host receives when it fetches an MCP App

To draw an MCP App, the interactive UI that an MCP server shows in a Claude conversation, a host gets an address, a MIME type, the markup and some UI metadata. The MIME type must be `text/html;profile=mcp-app`, which JavaScript code writes as the constant `RESOURCE_MIME_TYPE` from `@modelcontextprotocol/ext-apps/server` (1.x). The address uses the `ui://` scheme, and the metadata can include a content security policy. These four values are the `uri`, `mimeType`, `text` and `_meta` fields of an entry in `contents`, returned by the `registerAppResource` callback. `DICE_HTML` stands for the HTML string.

```js
async () => ({
  contents: [{
    uri: 'ui://quickstart/dice',
    mimeType: RESOURCE_MIME_TYPE, // text/html;profile=mcp-app
    text: DICE_HTML,
    _meta: { ui: { csp: { resourceDomains: ['https://unpkg.com'] } } },
  }],
})
```